Three conditions must hold before mixed Zoom Video SDK audio is written to disk in the Zoom plugin's Raw Audio Capture example for Windows: an open file, a non-null buffer and a length above 0. Ahead of that check, a null data pointer causes an early return, and a `std::lock_guard<std::mutex>` is acquired. The file is a `std::ofstream` opened in `std::ios::binary` mode. This logic belongs to the `AudioCapture` class and its `OnMixedAudio` method, excerpted here:

```cpp
void AudioCapture::OnMixedAudio(AudioRawData* data) {
    if (!data) return;
    
    std::lock_guard<std::mutex> lock(m_mutex);
```

```cpp
    // Write PCM data
    if (m_outputFile.is_open() && buffer && length > 0) {
        m_outputFile.write(buffer, length);
    }
```